**How Linked billing was set up at launch**

Linked billing arrived on Claude Platform in beta on November 17, 2026, so that an app's customers could pay for its Claude usage through their own Claude organization. The developer used the `user-profiles-billing-2026-10-01` beta header. Once a customer had linked their organization, the developer set `billing_policy` on each `/v1/messages` or `/v1/chat/completions` request to choose who pays. The feature worked for customers whose organization pays Anthropic directly for API usage.